**Q: I'm streaming a Claude API response with tools, and my JSON parser chokes on each chunk of the tool call. Isn't every event supposed to be valid JSON I can use right away?**

Not for the tool input. As described in the evaluation set of the Claude Cookbook guide on retrieval augmented generation (July 2, 2024), a streamed `tool_use` content block arrives as partial JSON strings, delivered in `content_block_delta` events. Each string is only a fragment of the whole.

Your client should work in two steps:

1. Accumulate the partial strings from the `content_block_delta` events.
2. Parse the accumulated JSON once the `content_block_stop` event has arrived.

For the parsing itself, the options named are Pydantic and the SDK helpers.